**Auditing a budget pause after the fact**

Someone reviewing a Claude Managed Agents (beta) session the next morning may want its totals from the moment the spend cap paused it. The events list has them. Find the idle event with the stop reason `budget_reached` and step back one entry: that entry is a cumulative snapshot of usage and cost. This technique works for other stop reasons too, since a snapshot is emitted right before each move to idle. Clients watching the session stream receive it as well, under the event type `session.usage`.